**Could someone walk through real numbers for how Claude's task budget counts down over a tool loop?**

Take a Claude API loop using the task budgets beta (header `task-budgets-2026-03-13`), an advisory token allowance for the loop. It has one `bash` tool and `task_budget: {type: "tokens", total: 100000}`, and the user asks for a security audit of a repo.

| Request | Charged to the budget | Left afterward |
| --- | --- | --- |
| 1 | 5,000 for thinking plus a tool call | about 95,000 |
| 2 | 6,800: a 2,800-token tool result and 4,000 for thinking and a second tool call | about 88,200 |
| 3 | 7,200: a 1,200-token tool result and a 6,000-token final report | about 81,000 |

Requests 2 and 3 resend the full history, yet each row deducts only the new tool result and the newly generated tokens.